**Archiving the same service account twice**

*My cleanup job sometimes reruns after a crash. If it archives a Claude API service account that it already archived, do I get an error? Does the archive timestamp move forward?*

Neither happens. The beta Archive Service Account endpoint, `POST /v1/organizations/service_accounts/{service_account_id}/archive`, is idempotent, meaning that a repeated call leaves the same result as the first. When you re-archive an account that is already archived, the response returns the service account with its original `archived_at` timestamp. If the first run recorded `"archived_at": "2019-12-27T18:11:19.117Z"`, the rerun shows that same value, so your job can repeat the call safely.